**Can I estimate the next request's size by measuring the characters in the blocks Claude returned? Some thinking blocks have no text at all.**

That method undercounts. On the Claude API, a kept thinking block counts at the length of the full thinking, even when its `thinking` text is empty.

A Claude Opus 5.5 example shows the scale. The first request had 64 input tokens and 505 output tokens, of which 163 were hidden thinking. The follow-up request had 583 input tokens. The first request's input plus all of its output comes to 569, while leaving the hidden thinking out would give only 406. Claude Opus 5.5 keeps thinking from all earlier turns by default, so those blocks keep counting as input. Use token counting to measure a conversation before you send it.